To look 60 or 90 days ahead instead of the default `30` when checking cash before payroll, an owner sets the `--horizon` argument, which controls the forecast window in days. To name a specific day for the run, the owner can add `--payroll-date`; leaving it out means the next scheduled pay date applies. These are the two arguments parsed by the plan-payroll skill in Anthropic's Small Business plugin.